Lucía, a product manager at a travel booking company, has a list of search problems found on her site. She needs them written up so that the team's AI coding tool can act on them, and she wants confirmation afterwards that the fixes worked.

Rampify, a plugin in the Claude marketplace, turns findings into feature specs that an AI coding tool can implement. Commits can be linked back to those specs, which ties each code change to the write-up behind it. The division of labor matters here: Lucía or her coding tool makes the change. Rampify's role comes afterwards, when it checks the change with its next scan. Her workflow is therefore to turn a finding into a spec, have it implemented, link the commit to the spec, and review what the following scan reports.